The platform team at an online travel agency wrote its environment-provisioning tool in Python and is now porting it to Go, with a PHP version planned for an older back office. They were about to hand-write HTTP calls because they couldn't find the matching methods.

The Anthropic SDKs already expose the workspace endpoints of the Claude Platform Admin API. Workspaces separate projects, environments or teams inside an organization. The accessor's spelling depends on the language:

| Language | Accessor |
|---|---|
| General form, as in Python | `client.organization.workspaces` |
| C#, Go | `client.Organization.Workspaces` |
| Java, Rust | `client.organization().workspaces()` |
| PHP | `$client->organization->workspaces` |

The Go port uses the capitalized form, and the PHP tool uses the arrow form. Both still need Admin API credentials, such as a Console Admin API key, because keys scoped to a single workspace don't work on these endpoints.